**Q: I was under the impression that Claude Code always shows me commits before pushing. After `/ship`, Claude pushed a fix and replied to a reviewer before I saw either. Is that a bug?**

It is how a watch works under certain conditions. A watch is Claude's ongoing work on your pull request, which starts after `/ship`'s review or when you type `/steward`. In auto mode, or where your rules or the sandbox allow a command, the watch can push commits or answer a reviewer before you have seen them. If you would rather see those first, you can ask Claude to check with you first.